A platform engineer has just taken over her company's Claude API organization. Her manager asks her to map out which API paths control the organization's federated identity setup, so that the team can script it.

The Federation endpoints of the Claude API manage workload identity federation, abbreviated WIF. They sit among the organization endpoints under `/v1/organizations/` and fall into three groups:

```
/v1/organizations/federation_issuers
/v1/organizations/federation_rules
/v1/organizations/federation_rules/{federation_rule_id}/workspaces
```

The first group handles federation issuers and the second handles federation rules. The third handles the workspaces attached to one particular rule, which is why its path is nested under a `federation_rule_id`. Her map therefore has two top-level collections and one nested collection. Calls to any of the three need an OAuth access token with the `org:admin` scope, and Admin API keys are not accepted.